A paralegal opens Claude Desktop on Monday morning and sees that the sign-in screen no longer shows her firm's name as it used to. She messages IT to ask whether her laptop was dropped from the firm's setup.

A recent settings change accounts for it. The firm's administrator turned on **Keep only your organization ID and restrictions on disk**, found in the Enterprise Admin Console under **Organization settings**, on the **Telemetry & updates** page under **Desktop 3P**. From Claude Desktop 2.7032.0, each device keeps a partial configuration copy that normally includes the organization's ID and name, and the app applies it at launch. With the switch on, the copy holds only the organization ID and restrictions. The sign-in screen therefore can't show the organization's name until the app has downloaded the configuration.